Skipping everything except text is built into the way the Anthropic Java SDK quickstart outputs a Claude reply, and no explicit `if` statement is needed. A Messages API response arrives as a series of content blocks. The loop visits each one and asks for its text form; blocks of another kind are passed over, while text blocks get printed with `IO.println`. The pair of calls doing the filtering is `block.text()` followed by `ifPresent`, applied to each element of `message.content()`:

```java
for (var block : message.content()) {
    block.text().ifPresent(textBlock -> IO.println(textBlock.text()));
}
```